**Q: `effort` vs. `max_tokens` in the Claude API. Aren't they two knobs for the same thing?**

They both affect what thinking costs you, but they work differently. The `effort` parameter guides how deeply Claude thinks. It is guidance only and doesn't guarantee any token count. The `max_tokens` parameter is a hard ceiling on a request's total output, and that total combines thinking with the response text.

Reach for `effort` when you want Claude to think more or less deeply, and set `max_tokens` when you need a limit that a request cannot exceed. Since thinking and the visible answer share that limit, set it high enough to leave room for both.